**Q: On an older Claude Code install I see `Incompatible auth server: does not support dynamic client registration`. My MCP server doesn't use OAuth at all, since a `headersHelper` provides its Authorization header. What's going on?**

That message can mask a rejected credential on versions before v2.1.248. Those versions of Claude Code ran OAuth discovery even for a server whose `headersHelper` supplied the `Authorization` header. The discovery step could fail with the dynamic client registration error, and the actual rejection went unreported. From v2.1.248, Claude Code doesn't fall back to OAuth for such a server, and an HTTP 401 or 403 produces `Server rejected the Authorization header minted by the configured headersHelper`. Check that your helper prints an `Authorization` value the server's endpoint accepts.